**What does a successful credential archive response look like?**

*I'm defining a type for the result of archiving a vault credential on the Claude API. Which keys should I expect to see?*

Anthropic's example 200 response for the beta endpoint `POST /v1/vaults/{vault_id}/credentials/{credential_id}/archive` has nine top-level fields: `id`, `archived_at`, `auth`, `created_at`, `metadata`, `type`, `updated_at`, `vault_id` and `display_name`.

```json
{
  "id": "vcrd_011CZkZEMt8gZan2iYPQfSkw",
  "archived_at": null,
  "auth": {
    "mcp_server_url": "https://example-server.modelcontextprotocol.io/sse",
    "type": "static_bearer"
  },
  "created_at": "2026-03-15T10:00:00Z",
  "metadata": {
    "environment": "production"
  },
  "type": "vault_credential",
  "updated_at": "2026-03-15T10:00:00Z",
  "vault_id": "vlt_011CZkZDLs7fYzm1hXNPeRjv",
  "display_name": "Example credential"
}
```

This is a `BetaManagedAgentsCredential` object, representing a credential stored in a vault. In this sample, `auth` and `metadata` are nested objects and `archived_at` is `null`. Sensitive fields never appear in responses.